**Keeping keys and tokens out of the repository**

A workflow for the Claude Code GitHub Action has to authenticate without the credential being written into any committed file. The rule covers both API keys and OAuth tokens: neither is ever committed. Save the value in GitHub Secrets and point to it with a `secrets` expression. Use the first line below for an API key, or the second for a Claude subscription's OAuth token.

```yaml
anthropic_api_key: ${{ secrets.ANTHROPIC_API_KEY }}
claude_code_oauth_token: ${{ secrets.CLAUDE_CODE_OAUTH_TOKEN }}
```